To confirm that broken histories really get caught, an engineer on a food-delivery support bot suggests tampering with a few live customer chats. That is the wrong place to test. The self-test that proves the enforced path of the preserved-thinking check (the match between replayed `thinking` blocks and the conversation that produced them) should run with a test key, never against production traffic.

The probe from the preserved-thinking migration workflow sends three requests: it mints a thinking block, replays it honestly, then replays it with the first user message edited.

```text
python3 shared/preserved-thinking-migration/drop_block_probe.py --self-test --model <the target model id> --yes --mode error
```

With `--mode error`, expect a 400 on the edited replay. The probe always sends the `thinking-binding-controls-2026-08-01` beta value, authenticates against `/v1/messages` on the first-party API only, and is billed at the model's normal rates. Put the test key in `ANTHROPIC_API_KEY`; if `ANTHROPIC_AUTH_TOKEN` is also set, only the token is sent.